**Auto mode classifier in Claude Code: package registries and repointed endpoints**

The auto mode classifier, a model that reviews Claude Code actions for you, blocks by default routing a package install around your internal package registry to a public registry. That rule applies when an internal registry or mirror is listed in your environment, or when you've told Claude in the conversation that one exists. A second rule blocks repointing an API base URL, proxy endpoint, webhook receiver, or registry mirror at a third-party host that doesn't fit the task, including in example files like `.env.example`.